**Why editing `.zshrc` or `.mcp.json` prompts in Claude Code**

Ask Claude to change `.zshrc` in `acceptEdits` mode and Claude Code prompts, although ordinary edits run without asking there. `.zprofile`, `.zshenv`, `.zlogin`, and `.zlogout` behave the same way, as do `.bashrc`, `.bash_profile`, `.bash_login`, `.bash_aliases`, `.bash_logout`, `.profile`, and `.envrc`. Writes to `.claude.json`, `.mcp.json`, `.devcontainer.json`, `.gitmodules`, and `.gitconfig` also prompt. In `dontAsk` mode these writes are denied instead. All of them are on Claude Code's list of protected files.